# Troubleshooting: Claude Code display and prompt history in the terminal

## The conversation is missing from my terminal's scrollback

Claude Code has a fullscreen renderer that draws on the terminal's alternate screen. To keep the conversation in the terminal's native scrollback instead, opt out of that renderer with the variable added in version 2.1.132 (May 6, 2026):

```bash
CLAUDE_CODE_DISABLE_ALTERNATE_SCREEN=1 claude
```

## Synchronized output is not turned on in my terminal

Claude Code auto-detects terminals for synchronized output, and the detection misses some of them. Emacs `eat` is one such terminal. Version 2.1.129 (May 6, 2026) added an override that force-enables synchronized output:

```bash
CLAUDE_CODE_FORCE_SYNC_OUTPUT=1 claude
```

The two variables address different things. The first selects where the conversation is drawn, while the second switches on synchronized output where detection fails.

## Ctrl+R shows prompts from unrelated projects

This is the intended behavior and not a fault. Ctrl+R opens the history picker, which searches earlier prompts. Version 2.1.129 changed its default scope to all prompts across all projects, which matched how it worked before 2.1.124. Press Ctrl+S inside the picker to narrow the results to the current project or session.

## Setting one of these variables changes nothing

Compare the output of `claude --version` with the release that introduced the variable: 2.1.129 for `CLAUDE_CODE_FORCE_SYNC_OUTPUT` and 2.1.132 for `CLAUDE_CODE_DISABLE_ALTERNATE_SCREEN`. Both releases carry the date May 6, 2026, so the date alone does not tell them apart.